**`ApiEnum<string, T>` on union classes in C# SDK v13**

`ApiEnum<string, T>` is the type of a union class's `Type` property in v13 of the Anthropic C# SDK, replacing the `JsonElement` of v12. `T` is a new enum with one member per variant, such as `ContentBlockType`. `ContentBlock.Type` and `RawMessageStreamEvent.Type` are examples.

```csharp
if (block.Type.Value() == ContentBlockType.ToolUse) { }
```

`block.Type.Raw()` returns the string, even one that this SDK version has no enum member for. Unions told apart by `Name` or `Command`, such as `BetaMemoryTool20250818Command.Command`, change the same way. A variant class's `Type`, such as `TextBlock.Type`, is still a `JsonElement`.